**Q: Say inbox-manager has written a pile of replies and I only want to send one of them myself. Where is the full text, and must I approve the whole batch first?**

The full text sits below the digest, and no batch approval is needed to use one reply. The inbox-manager skill in Anthropic's Small Business plugin places draft bodies after the email digest, not inside it, in the same order as the digest's list of drafts. That keeps the digest skimmable and lets the owner read any draft before approving.

In the artifact rendering of the digest, each draft body is a copy block, which is the copy-button component from the style guide. A single reply can therefore be copied and sent by hand without approving the batch.